After flipping a switch in Claude Code so that her team's plugin catalog would stay current, Amara, a mobile developer, sees that the project's settings file has changed too. She had not edited it by hand.

The switch she used is the auto-update toggle under `/plugin` **Marketplaces**. It writes `autoUpdate` to the marketplace's entry in `known_marketplaces.json`, the file under `~/.claude/plugins/` that records each marketplace Claude Code has fetched. When user, project, or local settings also declare that marketplace under `extraKnownMarketplaces`, the toggle writes `autoUpdate` there as well. Amara's project settings declare the marketplace, which explains the change.

The second write matters because Claude Code checks the `extraKnownMarketplaces` value before the `known_marketplaces.json` value. The toggle is hidden when `DISABLE_UPDATES=1`, `DISABLE_AUTOUPDATER=1`, or `CLAUDE_CODE_DISABLE_NONESSENTIAL_TRAFFIC=1` is set, unless `FORCE_AUTOUPDATE_PLUGINS=1` is set too.